**How an earlier booking confirmation reaches a later Claude request**

Suppose a calendar agent created an event two passes ago and got back `{"event_id": "evt_123", "status": "created"}`. That confirmation is still part of the newest Claude Messages API request, along with the user's opening instruction and everything Claude replied in between. The reason is that the Python program never starts a fresh conversation array. It adds to a running history and passes it on each call:

```python
messages.append({"role": "assistant", "content": response.content})
messages.append({"role": "user", "content": tool_results})
```

That running history is the `messages` list, and `tool_results` holds the latest tool outputs.